**Choosing a UI framework for a Zoom Video SDK app on Windows**

The video-sdk/windows skill, part of the partner-built Zoom plugin in the anthropics/knowledge-work-plugins repository, describes three ways to put a user interface on the Zoom Video SDK for Windows. The deciding question is the framework the app uses.

**If the app is native Win32 C++**, it calls the SDK directly and displays video through the Canvas API, in which the SDK renders into the app's window handle (HWND). No wrapper is involved.

**If the app is WinForms on .NET**, it reaches the C++ SDK through a C++/CLI wrapper and works with Raw Data, receiving frames itself. Raw capture in this SDK yields video as YUV420 frames and audio as PCM, and the skill's WinForms route turns YUV into a Bitmap. The C++/CLI patterns it names for this route are gcroot, Finalizer and LockBits. Its production concerns are IDisposable and thread safety.

**If the app is WPF on .NET**, it also goes through a C++/CLI wrapper and works with BitmapSource. For converting a Bitmap to a BitmapSource, the skill names `Freeze()` and Dispatcher, and its production guidance for WPF concerns performance optimization.

| Framework | Route to the SDK | Video approach |
|---|---|---|
| Win32 | Direct | Canvas API |
| WinForms | C++/CLI wrapper | Raw Data |
| WPF | C++/CLI wrapper | BitmapSource |

Sending media is a separate use case in the skill. Custom video and audio can be injected into a session as a virtual camera or virtual microphone by following the external source pattern. All three UI options are documented in `examples/dotnet-winforms/README.md`.